After forking a demo agent for his startup, a founder wants to clear old issues and branches before a first run. He is about to use the project's cleanup command and pauses to ask which repository it will touch.

The pause is justified. In Anthropic's archived riv2025-long-horizon-coding-agent-demo, the Makefile default points at the original deployment's repository (shown here with placeholders):

```makefile
GITHUB_REPO ?= <ORIGINAL_OWNER>/<ORIGINAL_REPO>
```

`make reset` uses this value to close issues and delete branches. Running it on a different deployment without overriding `GITHUB_REPO` would therefore affect the wrong repository.

LEARNINGS.md, the project's deployment notes, recommends one of two fixes. He can remove the default entirely, which forces an explicit override, or he can detect the repository automatically with this command:

```bash
gh repo view --json nameWithOwner -q .nameWithOwner
```